**Visual context sharing and image uploads**

Visual context sharing in Claude in Chrome lets a user show Claude something by uploading an image or capturing a screenshot of a specific screen region. It points Claude to the exact button, field, or detail, which is much faster than describing a complex layout in words. Image uploads is a related capability: the user gives Claude an image and says where to upload it, such as an expense report, a form attachment, or a picture upload.